**An independent check or the highest capability from two models**

When a Claude Code task is high-stakes and an independent review is worth more than the cost, one Opus can do the work while another Opus reviews it. When the goal is the most capable combination and the account has Fable access, Fable fills both roles, since Claude Code doesn't apply Opus or Sonnet as a reviewer for a Fable main model. The reviewing version can't rank lower than the working one, so Opus 4.8 can't review Opus 5. These are the Opus-Opus and Fable-Fable pairings of the deprecated advisor tool.